# Checklist for running the agents-md mod from its source folder

The agents-md mod is the Claude Code plugin that brings `AGENTS.md` files in as project instructions. Its source lives in `mods/agents-md` in the anthropics/claude-code repository.

**Find the parts.** The module is `hooks/register.ts`, and the rest of `hooks/` holds its pieces. Tests are in `tests/` and run under `claude plugin test <this folder>`.

**Start it from the folder.**

```
claude --plugin-dir mods/agents-md
```

Run this way, its entry under `pluginConfigs` in settings takes the key `"agents-md"`, where the built-in copy uses `"agents-md@builtin"`.

**Know the division of labour.** On the `prompt.context` event a hook receives the files behind `claudeMd` in load order, as `{ path, kind, content, parent? }` entries whose kind is `managed`, `user`, `project`, `local` or `memory`, and it returns a modified list. Rendering, preamble, framing and the announcement of file names all belong to the engine.

**Check the launch conditions before suspecting a bug.** Under `--safe-mode`, `CLAUDE_CODE_DISABLE_CLAUDE_MDS`, or `--bare` without `--add-dir`, the engine loads no instruction files, and the plugin neither finds nor adds any, whichever file name is involved.

**Look for the old option key.** If `instructionFiles` reads as its default, a leftover `projectInstructions` value is still honoured for now. `both` acts as `claude-md-and-agents-md`, `none` as `managed-only`, `agents-fallback` as `claude-md-or-agents-md` and `claude` as `claude-md`. Any other value acts as `claude-md` and never as the default. Setting `instructionFiles` to a non-default value ends this, and the transcript then asks for the old key's removal.